A backend developer at a logistics company already reaches Claude through Bedrock and keeps getting uneven results from the instructions she writes. She wants a course that teaches the craft from the ground up and matches the setup she works in.

Anthropic's Prompt Engineering Interactive Tutorial - Bedrock Edition is meant for that purpose. It lives in the anthropics/courses repository on GitHub, in the folder `prompt_engineering_interactive_tutorial/AmazonBedrock`. Its README says the course is intended to provide "a comprehensive step-by-step understanding of how to engineer optimal prompts within Claude, using Bedrock."

The parent folder, `prompt_engineering_interactive_tutorial`, has its own README with the same stated aim but no mention of Bedrock in that aim. Because she uses Bedrock, she opens the `AmazonBedrock` folder and follows the edition written for it.